**Upgrading the model behind a legal-intake chatbot**

A developer maintains a chatbot that sorts incoming client questions for a small law office. She plans to move it to a different Claude model, and she assumes that the setting controlling whether Claude reasons before answering will carry over with the same effect.

On Claude Platform, that setting is the `thinking` field. Thinking is configured there, and the effect of a given value depends on the model that receives the request. One value of `thinking` is therefore not guaranteed to behave alike across Claude models.

Her migration should treat the model and the `thinking` value as a pair. She looks up what the new model does with the value her chatbot currently sends, and she changes the `thinking` field if that behavior differs from what the intake flow needs.